Assembled, at the time of Anthropic's case study of the company, was developing features to help businesses deploy the right resource at the right time. It used two models for this work: Claude 3.5 Sonnet for complex reasoning tasks and Claude 3 Haiku for high-speed operations. Assembled's support platform analyzes the skills that different types of issues require and automatically routes each case to the optimal handler, either an AI agent or a human with specific expertise.